**Reaching the third-party inference settings on macOS, Windows, and Linux**

Getting to the window where Claude Desktop is configured for a third-party inference provider takes two menu steps. Windows and Linux users begin at the ☰ application menu, found at the top-left of the sign-in screen, while macOS users begin at the menu bar. Step one is **Help → Troubleshooting → Enable Developer Mode**. Step two brings up the in-app configuration window, and the item to choose is **Developer → Configure Third-Party Inference…**.